**Timeline of a migration and the files it leaves behind**

The CLAUDE.md in Anthropic's Claude Code Migration Kit is the operating manual that Claude Code sessions follow when porting a codebase to another language. Prompts in `prompts/` run each step, and Claude should use them rather than improvise another process where a prompt exists.

**Before Step 1.** If the artifact paths below are absent, the migration has not begun. Claude runs `prompts/00-feasibility.md` and stops at its verdict. At this feasibility gate the human decides the model plan (prompt 00's Model plan section), which then binds prompts 01 through 06 through explicit `[model]` placeholders.

**Step 1, create the map and the rules.** The rulebook is copied from `templates/` to `migration/RULEBOOK.md`. Prompt 02 produces the gap inventory at `migration/inventory.tsv`. Prompt 01's closing action uses `scripts/make_manifest.py` to create the work manifest, `migration/manifest.tsv`. The dependency map, created by `scripts/depmap_*`, lives in `migration/depmap/` as edges.tsv, order.txt and cycles.txt.

**Step 2, stress-test the rules.** The report goes in `migration/stress-test/`.

**Step 3, translate everything.** The manifest is the input, and translated output lands at paths set by the rulebook's naming rules.

**Steps 4 to 6.** The remaining steps are compile, run it, and match behavior.

**At the gates.** A gate is a point where a phase stops for human sign-off. Each prompt writes one line per gate to the cost log, `migration/cost-log.tsv`. The deviation log, kept as a section of `migration/RULEBOOK.md`, is also written at gates. One thing that must be entered there is any case of subagents running on an untriggered default model, which CLAUDE.md calls a process violation.